**Fixing file and TLS causes behind the Windows `Failed to ...` install messages**

`Failed to get latest version`, `Failed to get manifest` and `Failed to download binary` from the Claude Code Windows install script are resolved by fixing the specific error behind them and then running the install command again. If that error is `The process cannot access the file`, clear the Claude Code downloads folder. If it's a TLS or certificate error, such as `SSL/TLS secure channel` or `schannel`, apply the fixes for TLS or SSL connection errors.